**Q: My skills page in Claude is split into sections and some entries are gray. What am I looking at?**

In a Claude Team or Enterprise organization, Customize > Skills sorts your skills into three sections:

- **Personal skills** are the ones you created or uploaded.
- **Shared with you** holds skills that colleagues shared directly with you. These are the gray ones, and they stay grayed out until you enable them.
- **Organization skills** are skills an owner provisioned and skills published to the organization. You install these from the directory.

To use a grayed-out skill from a colleague, enable it.